Before a weekend experiment, a graduate student named Wei wants to know whether his old lab machine and his API key can run a multi-step web-research benchmark against Claude. The agentic search harness in the Claude Cookbook notebook published on June 25, 2026 has three requirements:

- Python 3.11+
- the `anthropic` Python SDK at version 0.111.0 or later
- an Anthropic API key with access to the `web_search`, `web_fetch`, and `code_execution` server tools

All three tools are needed because the harness has Claude call search and fetch from Python code inside the code execution sandbox. Wei upgrades Python if it is older than 3.11, confirms his key's tool access, and runs the notebook's install cell:

```
%pip install -U "anthropic>=0.111.0" pandas python-dotenv
```

The notebook also expects him to be comfortable with the Messages API, basic tool use, and agentic loops.